**Q: A large account of ours asked, "Do we have to use your bucket?" We serve Claude to them from our own Google Cloud project with Enterprise Frontier Safeguards. What do I tell them?**

Tell them no. On Claude Models on Google Cloud (Google managed), Enterprise Frontier Safeguards (EFS, in beta) normally stores retained prompts and responses in your platform's Cloud Storage bucket, but an end customer can hold their own key and bucket.

You, the platform, do the configuring. Each end customer has a user profile in your Anthropic organization, and you set their key and bucket on that profile with the data controls API, which is also in beta. Ask your Anthropic account team for the full steps before you begin, since extra rules cover ownership proof, approval and which projects send the requests.